**Troubleshooting: Claude Opus 5.6 returns a data retention error**

*Symptom.* An organization with legacy zero data retention (Legacy ZDR) and no Anthropic account team calls Claude Opus 5.6 on the Claude API and receives a 400 response:

```json
{
  "type": "error",
  "error": {
    "type": "invalid_request_error",
    "message": "In order to access this model, your organization or workspace must have data retention enabled."
  }
}
```

*Cause.* Claude Opus 5.6 is a Covered Model, so it needs 30-day retention unless the organization qualifies for zero data retention with it. The current configuration doesn't meet that requirement.

*Fix A: seek coverage under Legacy ZDR.* Without an account team, the route is an application in the Verification Portal, except for organizations that already qualify for Enterprise Frontier Safeguards. Submitting the application doesn't extend coverage. The arrangement includes the model only once Anthropic approves, and approval isn't given to every applicant. Even after approval, requests under the Cyber Verification Program might remain outside that eligibility, so consult the program's rules for Legacy ZDR.

*Fix B: enable retention in a workspace.* On the Claude Console's Data retention page, select a workspace, choose **Standard data retention**, click **Save**, and accept the terms. Requests to Covered Models from that workspace then succeed.

*Complications with the default workspace.* The Console may report that the default workspace's retention is managed at the organization level. In that case, apply the setting to a different workspace. Where the default workspace can be changed, consider who else uses it. People who sign in to certain apps with a Claude Console account and never pick a workspace have their requests routed to it, and 30-day retention would cover their requests as well. Enabling retention in a separate workspace avoids retaining them.